Users who update a Model Context Protocol (MCP) client may meet a consent dialog during local server installation that earlier versions never showed. The change results from the client revising its installation flow, which it can ship in a new version while existing functionality keeps working. Updating that flow is what compliance demands of clients under SEP-1024, the proposal on client security for local server installation that was created on 2025-07-22.